The tool search tool is a Claude Platform feature that lets Claude discover and load tools on demand. It covers two steps. Discovery is finding a tool, and loading is bringing that tool in for use, with both happening when the need arises. What it searches for is tools, which sets it apart from the web search tool on the Claude API, whose role is to search the web and cite results.